A Polish nurse working in Spain would like to look for cheap flights home in the language that comes naturally, rather than translating her request into English first. Her colleague from France has the same wish.

The LetsFG plugin for Claude works in 15 languages. Its marketplace listing illustrates this with the phrase for cheap flights in four of them: "tanie loty", "vuelos baratos", "günstige Flüge" and "vols pas chers". The listing gives the count of 15 without naming every language. Since LetsFG takes flight requests that the user puts to Claude in plain words, the nurse's Polish and her colleague's French both appear among the examples LetsFG shows.